**Q: Need a sample `.mcp.json` for a stdio server inside a Claude Code plugin. It takes a config file and a database URL.**

Put this in `.mcp.json` at the plugin root:

```json
{
  "mcpServers": {
    "database-tools": {
      "command": "${CLAUDE_PLUGIN_ROOT}/servers/db-server",
      "args": ["--config", "${CLAUDE_PLUGIN_ROOT}/config.json"],
      "env": {
        "DB_URL": "${DB_URL}"
      }
    }
  }
}
```

The key `database-tools` is the name of the MCP (Model Context Protocol) server. `command` points at the server program, `args` passes it the config file, and `env` sets `DB_URL` for it. The `${CLAUDE_PLUGIN_ROOT}` placeholder resolves to the plugin's installation directory, so neither path has to be hard-coded. Claude Code starts the server automatically when the plugin is enabled.